**`tools.mcp_toolset.default_config` on `anthropic_beta_bedrock_agent`**

`tools.mcp_toolset.default_config` is the default configuration for all tools from one MCP server. It is part of `anthropic_beta_bedrock_agent`, which represents a Managed Agents agent on Amazon Bedrock in the Anthropic Terraform provider. The block has two attributes, both optional. `enabled` is a Boolean for whether tools are enabled by default, and `permission_policy` is the default permission policy for tools from that server.

```terraform
default_config = {
  enabled           = true
  permission_policy = { always_ask = {} }
}
```